List Review Cases is an endpoint of the beta Compliance API on the Claude platform. It returns the review cases belonging to every organization that the calling API key can reach. By default the newest cases come first. Unless `status` is set, the result contains open cases and closed cases together.

```
GET /v1/compliance/review/cases
```